**My understanding is that the Eno.vn plugin bundles one connector and three skills. Have I got that right, and what are they called?**

That count is right. The connector is named "Eno Vn", and its job is to connect to eno.vn, a marketplace in Vietnam. The three skills each cover a different kind of request in Claude Code:

- `chat-and-offers` deals with conversations between buyers and sellers and with offers in VND.
- `find-a-rental` looks for a flat, house or room to rent in Vietnam.
- `sell-on-eno` lists and manages a shop's items, rentals, services or jobs.

All four parts are included in the Eno.vn plugin.